Bids from alternate suppliers need to be comparable, so the RFQ (request for quotation) package in Anthropic's Claude for Manufacturing plugin includes a response schedule that forces them to be. Alongside it go commercial terms, quality clauses, the demand picture, and the drawing and specification checked to be at the current revision. A person must release the package before any supplier receives it, a rule known as Gate 2. This is the fourth step of `supplier-escape-to-alternate-source`, carried out by `supplier-quote-request`.